**Compaction's role next to memory files**

Compaction automatically summarizes a Claude conversation on the server as it nears the context window limit, which holds the active context to a small size with no bookkeeping on the client. Its counterpart is the memory tool, where Claude saves files under `/memories` in storage that your application controls. Anything that has to come through summarization intact belongs in those files. For a long-running agent, enabling the two together is worth considering because each covers a different need.